Session ID trace propagation in Anthropic's re:Invent 2025 coding agent demo is the job of `opentelemetry-api`, version 1.20.0 or later. Getting messages written with `logger.info()` into CloudWatch takes a different package. The riv2025-long-horizon-coding-agent-demo repository requires ADOT (AWS Distro for OpenTelemetry) for that purpose, listed in its onboarding guide at version 0.13.0 or later under the package name `aws-opentelemetry-distro`.